The usage endpoint and the cost endpoint of the Usage and Cost Analytics API accept the same parameters for projects and project tags. Each can group results, giving a row per project or per tag value, and each can filter results to named projects or to usage with a given tag value. A form such as `group_by[]=claude_project_id` therefore works on either endpoint. This reporting by project and project tag has beta status, and its beta header is `analytics-usage-cost-2026-08-24`.